A program officer who has reviewed nonprofit budgets for years hears that her foundation may adopt an AI tool for financial review. She wants to know whether the software is meant to take over the judgment she brings to each grant.

The Patrick J. McGovern Foundation (PJMF), which built the Claude-powered Grant Guardian tool for financial due diligence on grants, centers its approach to AI on keeping humans in the loop, according to Anthropic's customer case study. The foundation develops AI tools that augment human expertise rather than replace it. In Grant Guardian, Claude extracts key metrics from a nonprofit's documents into a standardized profile, and the tool helps reviewers identify areas needing further conversation. "We do not position or expect the tool to be used as the deciding factor," said Nick Cain, PJMF's Vice President of Strategy & Innovation.